A sales rep at a company that sells an architecture-drafting assistant built on Claude wants to promise every new client the same safeguards package in the standard contract. The developer who owns signup has to say whether the flow can simply turn it on for all accounts.

It can't. Enterprise Frontier Safeguards (EFS) on Claude Platform isn't available to every end customer through the platform that serves them. Anthropic's customer eligibility rules apply when the platform onboards each customer, and they settle two questions: how the platform establishes whether that customer is eligible, and how it serves the customer if EFS isn't an option. The signup flow therefore needs an eligibility decision per customer, plus a second serving path for the clients who end up without EFS.